**Decision Guide: Missing, Empty or Unknown in data-consolidate**

The data-consolidate skill in Claude for Manufacturing builds a multi-tab dataset from plant exports and connectors. Its instructions distinguish between data that came back empty, data that could not be obtained and data whose status is not known. The cases below show which treatment applies.

**Did an Infor M3 list call return "Record does not exist"?** Report an empty result. Infor M3 is one of the two ERP systems the skill reads, and this reply does not mean that the pull failed.

**Is a customer-added field absent from NetSuite, the other ERP?** Report that it is missing and continue. The skill says never to hard-fail on this.

**Is an export file open and locked?** Name the file, then process the remaining ones.

**Is the run connector-only, with no files?** Name the production output, downtime, inspection, plan and lots tabs as missing, and do not emit them empty. Lots cannot be built because only the MES (manufacturing execution system) or quality exports supply lot numbers. The skill's reasoning is that an absent tab marks a gap by name, while an empty tab reads as "nothing happened."

**In that connector-only run, which keys get joined?** Only those that exist on both sides of a connector are joined and classified. Keys are identifiers such as part number or sales order. Claude is told not to invent MES-shaped mismatches when no MES file was ever present.

**Does a routing, the list of a part's operations, lack a revision?** Treat the revision as unknown. It is never assumed to be the current one.